Registration week is approaching at a university, and Amara, who runs the operations team, worries about the redesigned enrollment system. Thousands of students may log in together, and she wants the design to say what happens under that pressure or when a server dies.

The system-design skill, part of the Engineering plugin in Anthropic's anthropics/knowledge-work-plugins repository, handles this in its fourth step, Scale and Reliability. Four topics are listed there: load estimation, horizontal versus vertical scaling, failover and redundancy, and monitoring and alerting.

Each topic answers one of Amara's worries. Load estimation puts a figure on the expected rush. The scaling question compares adding more machines (horizontal) with using larger ones (vertical). Failover and redundancy address the dead server by planning what takes over. Monitoring and alerting determine how her team learns that something is going wrong.